# Decision guide: Claude Code 2.1.235 and 2.1.236 for organizations

Each question below points to a change in Claude Code, Anthropic's agentic coding tool, that matters when a team runs it.

**Should new sessions start on one model while people remain free to switch?**
Use `ANTHROPIC_DEFAULT_MODEL`, an environment variable added in 2.1.236. It determines the model on which new sessions begin. A choice made with the `/model` command still overrides it and persists across restarts, which is the difference from `ANTHROPIC_MODEL`.

**Does the team use Bedrock, Vertex AI or Foundry, or run with telemetry disabled?**
Version 2.1.236 affects auto mode there. Auto mode is the permission mode that relies on a classifier for review, and in these setups the classifier was given the same defaults as on the Claude API, including severity-scored classification.

**Do Team or Enterprise members want to see their usage-credits spending?**
Point them to `/usage` on 2.1.236. That release made the command show the usage-credits spend row for members of those plans. Before anything is spent, a capped row is displayed at 0%.

**Does the team rely on Remote Control, which links a session to clients such as phones and claude.ai/code?**
Two releases apply. With 2.1.235, `claude rc` became subject to the enterprise-gateway availability check that interactive startup performs. With 2.1.236, a session is marked offline within seconds of the CLI exiting or its terminal closing.